**Support for the `tunnel-gateway` and `tunnel-client` images**

`tunnel-gateway` (the proxy image) and `tunnel-client` (the tunnel client image) get their support status from the release that they belong to. Releases of the Claude Enterprise MCP tunnel stack are numbered by Helm chart version, and Anthropic supports the images of release 3.0.0 and of later releases. Notice from Anthropic comes before any increase in that minimum release.